For automation work in a beehiiv workspace, Claude can be given tools whose names cover getting, adding, editing and deleting. The get tools are `get_automation` and `get_automation_email_content`. Adding and editing are represented by `add_automation_step` and `edit_automation_email_content`, and deletion by `delete_automation_step` and `delete_automation_trigger`. These six automation tools belong to the beehiiv connector, the Claude marketplace integration that connects a user's beehiiv workspace to Claude.